**Decision guide: choosing a skill in Google Sheets Skills - Automations.app**

This guide matches common spreadsheet goals to four skills in Google Sheets Skills - Automations.app, a plugin in the Claude marketplace. Each answer follows the purpose given in the plugin's listing.

**Is the goal to project figures, pace a budget or compare scenarios?**
Choose google-sheets-budget-forecasting. It is intended for building Google Sheets models for forecasting, budget pacing and scenarios, and for building them so that they are transparent.

**Is a new export arriving that has to be checked against an earlier one?**
That is the job of google-sheets-csv-import-and-reconciliation. The skill covers import planning and the reconciliation of new and prior exports, and an auditable raw snapshot is retained along the way.

**Does the task involve a formula that spills, meaning one whose output spreads across multiple cells?**
Turn to google-sheets-array-formulas, whether the formula is still being designed or already needs troubleshooting. The approaches listed for it are ARRAYFORMULA, FILTER, MAP or simple scalar formulas, that is, formulas that yield one value.

**Is a tracker being set up?**
The match is google-sheets-data-validation. Validation rules, dropdowns and conditional formatting are the three features it brings to the design of a Google Sheets tracker.

**What if a project has more than one of these goals?**
Match each part separately. A budget workbook fed by exports, for instance, has an import part that fits google-sheets-csv-import-and-reconciliation and a modeling part that fits google-sheets-budget-forecasting.